**Help desk reply: "Why is my `bearer` credential marked read-only?"**

*The ticket.* An administrator read a Bundle credential through the Claude Tag API, the beta available to Claude Enterprise organizations. The response had an `auth.type` of `bearer` and `read_only: true`. She asked why a type that the API supports is locked, and whether Claude can still write to the service.

*The reply.*

The type is only one of the possible causes. You're right that it isn't yours: `bearer` belongs to the four types that the API can add, along with `basic`, `gcp_service_account_key` and `oauth2_jwt_bearer`. The type explains the flag for credentials such as `oauth2_authorization_code` or `aws_sigv4`.

Two causes remain, and claude.ai is the place to check both:

- **A setting with no API equivalent.** Another port, a limit on HTTP methods or extra JWT claims make a credential read-only.
- **A credential that Claude can't use.** If it's waiting for approval or isn't enabled in claude.ai, it's read-only regardless of its type.

On your second question, the flag doesn't restrict Claude to reading. It tells you what the Claude Tag API is able to change. Whether Claude can use the credential at all is a separate matter: in the second case above it can't, but that follows from the approval or enabled state.

While the flag is `true`, your scripts can keep fetching the credential with `GET /credentials/{credential_id}`. A rename, any other update or a delete will fail with `400` and `credential_read_only`. Please make those changes in claude.ai.